**Our projected Claude API bill is about $800 a month. Which usage tier has room for that?**

Build or above. Each of the Start, Build and Scale tiers carries a monthly spend cap, meaning the maximum your organization can spend on the API in a calendar month:

| Usage tier | Monthly spend cap |
| --- | --- |
| Start | $500 USD |
| Build | $1,000 USD |
| Scale | $200,000 USD |

At $800 you would pass Start's cap but fit within Build's. The Custom tier works differently: organizations on it have no monthly spend cap, and their limits are arranged with their account team. Organizations are placed on tiers automatically, based on usage history and account standing.